A nurse who works rotating shifts keeps missing chances to send her father something nice and would like it to happen regularly without her remembering each time. The Shopping by Supraise plugin lets her set up gifts through Claude, either once or on repeat. The recipient can be herself, someone she knows or a stranger. One condition matters: a gift plan created in Claude stays paused until she turns it on at supraise.com. So after she and Claude set up the plan for her father, she has to visit the Supraise site and switch it on before it takes effect. Gift plans also require a Supraise account.